A manufacturing engineer is documenting a batch of housings made some weeks ago. The drawing has been revised since then, and the easiest thing would be to quote whatever the library shows today. The ncr-writeup skill in Anthropic's Claude for Manufacturing plugin tells Claude otherwise: "Cite the requirement at the revision the part was actually built to," not the current one.

When the two revisions disagree, Claude records both in the nonconformance report and says which one the part was made against. The skill specifically rules out silently taking the newer revision. For the housings, the report would show the revision used on the floor alongside the current one, with a plain statement of which governed the build.